**The workers have moved, and the old key's ID is unknown**

Revocation in self-hosted Claude Managed Agents works by key ID, a value such as `etok_01AbCdEfGhIjKlMnOpQrStUv`. Once the last worker has stopped using the old environment key, this admin CLI command revokes it, with the server API key piped in:

```bash
echo "$ANTHROPIC_API_KEY" | ./cma-server-admin revoke-key -base-url http://127.0.0.1:8400 -env env_01595EKxaaTTGwwY3kyXdtbs -key-id etok_01AbCdEfGhIjKlMnOpQrStUv -key-file -
```

If you didn't record the ID, look it up first. Keep the `-base-url`, `-env` and `-key-file` flags as they are and run the subcommand `cma-server-admin list-keys`.